A site reliability engineer named Tomás is asked in a meeting which teams' workspaces are tied to the place where the organization's telemetry goes. He has the ID of that destination, but no quick way to answer from his Go tooling.

In the Anthropic Go SDK, the beta method `client.Beta.Organization.TelemetryDestinations.Workspaces.List` answers the question, because it lists the workspaces of one telemetry destination. Tomás passes a context, the destination's ID as a string, and an `anthropic.BetaOrganizationTelemetryDestinationWorkspaceListParams` value:

```go
var params anthropic.BetaOrganizationTelemetryDestinationWorkspaceListParams
page, err := client.Beta.Organization.TelemetryDestinations.Workspaces.List(ctx, destinationID, params)
```

The SDK sends GET /v1/organizations/telemetry_destinations/{destination_id}/workspaces. Alongside the error, the call returns `*pagination.PageCursor[anthropic.BetaTelemetryDestinationWorkspace]`, a page whose items are `anthropic.BetaTelemetryDestinationWorkspace` values.